A quality assurance lead is comparing vendors that rebuild old business software with AI. His question for each is how it intends to prove the converted system is correct, and what it will invest in next.

LG CNS gave its answer in Anthropic's customer case study. The company runs LG CNS Build Factory, a turn-key software development service powered by Claude Code that modernizes decades-old enterprise systems. LG CNS said it plans to develop the service into a rigorous, verifiable modernization discipline, and it named three planned investments. The first is deterministic validation through decision-making. The second is automated quality measurement against golden datasets. The third is a harness that improves itself over time, where the harness is the orchestration layer built around Claude Code that connects legacy analysis, business logic extraction, code generation, testing, verification and quality management. These are stated plans, not delivered features.